**Section 4, Study Design (NIH/FDA clinical protocol template)**

Section 4, Study Design, of the NIH/FDA clinical protocol template in Anthropic's anthropics/healthcare clinical-trial-protocol skill takes no text directly under its own heading. Its instruction reads: "No text is to be entered in this section; rather it should be included under the relevant subheadings below." Those subheadings include 4.1 Overall Design, 4.2 Scientific Rationale for Study Design and 4.3 Justification for Dose.